A legal operations manager finishes setting up regulatory monitoring for her team and wants one place that says where updates come from, who decides whether to comment on proposed rules, and how often anything gets checked. In Anthropic's claude-for-legal GitHub repository, the `/regulatory-legal:cold-start-interview` skill, the setup interview of the regulatory-legal plugin, adds a "Feed configuration" block to the plugin's config for this purpose. The block is a template filled in from the interview answers. It records the free feeds, any paid feeds, and manual entry, and it ends with these lines:

```markdown
**Comment tracking:** [Enabled / Disabled]
**Default comment decision owner:** [name]
**Check cadence:** [daily / weekly]
```

She can open the block and see the person who owns comment decisions by default, whether comment tracking is on, and whether checks run daily or weekly.